A support lead for an online tutoring platform writes help text for her team. Tutors using the Windows app sometimes can't get into a lesson, and the app shows a code in the 3000s. She wants one instruction per code.

Session errors in the Zoom Video SDK are numbered from 3000. The Zoom plugin's Windows troubleshooting guide, in Anthropic's knowledge-work-plugins repository, pairs six of them with a solution. For 3001, Session_Join_Failed, check the session name and token. For 3002, Session_No_Rights, check permissions. For 3003, Session_Already_In_Progress, leave first. For 3005, Session_Reconnecting, wait for the reconnect. For 3008, Session_Need_Password, provide the password, and for 3009, Session_Password_Wrong, check the password that was entered. Her help page can separate the two password codes: one asks for a missing password, the other rejects a wrong one.